**So the default advice from Anthropic's FTO triage is nearly always a full study by patent counsel. Have I got that right, and who does it go to?**

That's right. The memo template of the `fto-triage` skill in the claude-for-legal ip-legal plugin lists a full freedom-to-operate study by patent counsel as its first-line recommendation. The one exception applies when the search found nothing and a comprehensive search already ran; both conditions must hold. For routing, the memo points to the patent outside counsel named in the practice profile, stored at `~/.claude/plugins/config/claude-for-legal/ip-legal/CLAUDE.md`. The same part of the memo also lists design-around options if a literal read was found, and license, validity-challenge or at-risk analysis as counsel directs.